**My prompt says to explain the plan before calling the tool, but with a forced call on Claude Opus 5 I get no text and no thinking at all. Is this a bug, and is it hurting quality?**

That is the expected behavior. Under forced tool use in the Claude API, where the `tool_choice` type is `tool` or `any`, the response opens with the `tool_use` block, the part that carries the tool call. Claude Opus 5, like other models that accept forcing, writes no explanation ahead of it, even when the prompt requests one. Thinking is skipped as well, so no `thinking` block appears.

As for quality, Anthropic's testing suggests that dropping the explanation doesn't reduce performance. If you need Claude Opus 5 to think or explain before a call, set `tool_choice` to `auto`, which permits that but doesn't guarantee a call.